**Message threads keep references to the objects you pass**

A message thread, created with `client.beta.messages.thread(...)` in the Anthropic TypeScript SDK (beta), does not copy the objects it is given. Editing one of those objects afterward can affect later requests, and that includes automatic resumes of a turn. For this reason, each user should have their own thread and their own objects.

```ts
function newThreadForUser() {
  return client.beta.messages.thread({
    model: 'claude-sonnet-5-6',
    max_tokens: 1024,
    system: 'You are a support agent for Acme.',
  });
}
```